**I've run out of practice cases, and I assumed Claude could only work with ones I upload. Is that right?**

No, Claude can also generate practice cases for consulting interview prep, and it can produce different types. You can ask it for profitability cases, market entry cases, growth strategy cases, or pricing cases.

Mixing the types is worthwhile because the variety exposes you to different patterns and frameworks, which improves your learning. If most of your practice so far has been on profitability, for instance, ask Claude for a market entry or pricing case next.